**Q: I joined my first Zoom Video SDK session and there's total silence, even though the other people say they're talking. What did I miss?**

Your app may not have started audio. The Video SDK troubleshooting reference in the Zoom plugin, a partner-built Claude plugin in the anthropics/knowledge-work-plugins repository, lists "Can't hear others" with the possible cause "Audio not started". Its solution is to call this method:

```
startAudio()
```

The reverse symptom has a separate entry in the same "No Audio" table. When other participants can't hear you, the reference points to microphone permission and says to request it. For silence on your own end, check whether `startAudio()` was called.